At the end of every task on her recipe-sharing app, Mei types the same paragraph into Claude Code: launch the app, try the changed screen, tell me whether it works. She repeats it for bug fixes, features and refactors alike.

A job that recurs across many tasks suits a subagent. In Claude Code, a subagent is a scoped helper that runs inside a single session, with its own context window and its own tool limits. Verifying that the app runs as expected is a typical use. Mei writes the helper as a Markdown file in `.claude/agents/`, giving it a name, a description of when to use it, and the tools it may touch. Because the helper has a separate context window, the main session stays focused on the task she gave it.